To replace the retail example's mock storefront with your own systems in `anthropics/commerce-agents`, you pass your backend and memory store to a factory function and run the resulting MCP server over streamable HTTP. Caps and memory settings go in through a `ShoppingAgentConfig`, a `memory_write_filter` is accepted too, and the executor's enforced rules are listed in `docs/safety.md`. The function is storefront-mcp-server's `build_server`, shown here with your own classes:

```python
from storefront_mcp_server import build_server

server = build_server(backend=MyStorefrontBackend(), memory_store=MyMemoryStore())
server.run(transport="streamable-http")
```